A 5-second, 6-second or 9-second clip is not something Sora 2 Image-to-Video can produce in QuickDesign. Only three durations exist for the model: 4, 8 and 12 seconds. The QuickDesign skill, published in anthropics/claude-plugins-community, records this fixed set as a hard fact for the slug `sora2-i2v` and tells anyone preparing a brief to plan around these discrete lengths.